Login keys for Claude Code, such as `forceLoginOrgUUID` and `forceLoginMethod`, belong in the MDM policy when a machine has both an MDM policy and a managed settings file. When Claude Code would select that policy over the file, it ignores any login keys in the file. Setting `managedSourcesBehavior: "merge"`, which otherwise applies every admin source that delivers a policy key, does not change this.